**Exercise: predict what this Claude Tag workspace code does**

An organization owner at a Claude Enterprise organization connected a Slack workspace to Claude Tag yesterday. A colleague proposes the following code for Anthropic's Terraform provider, which calls the beta Claude Tag API.

```hcl
data "anthropic_beta_claude_tag_slack_workspace" "main" {
  find_one_by = {
    slack_workspace_id = "T01ABCD2EFG"
  }
}

resource "anthropic_beta_claude_tag_slack_workspace" "main" {
  id = data.anthropic_beta_claude_tag_slack_workspace.main.id

  settings = {
    enabled = true
  }
}
```

1. Why are there two blocks with the same type name?
2. Does the resource connect the workspace?
3. Which channels get Claude after the apply?
4. What should be checked beforehand?
5. What remains if the resource is destroyed next month?

**Solutions**

1. The `data` block is a lookup. It takes Slack's ID for the workspace and yields the `slws_` ID that Claude Tag uses, and the `resource` block receives that value as its `id`.
2. No. This resource type manages settings for a workspace whose setup is already done, and here the owner did that part.
3. All channels that don't set their own value. A channel with its own stored value keeps it.
4. Two things. One is the Claude Tag spend limit, because Claude Tag starts without a monthly limit of its own and has none until somebody saves one in claude.ai. The other is the workspace's stored settings: the first apply permanently clears any that `settings` leaves out, so they must be written in or the workspace imported.
5. The workspace itself and its settings both stay in place.